`python3` in a Claude Managed Agents (beta) cloud sandbox starts Python 3.11, the default version. Python 3.10, 3.12, and 3.13 are installed alongside it, and each is started by its own version-specific command. The package managers pip, uv, and Poetry are included.

```bash
python3      # Python 3.11, the default
python3.12   # Python 3.12
```

This applies to `cloud` environments, the containers that Anthropic hosts.